The location check in a migration from Claude Models on Google Cloud (Google managed) applies to anyone using a multi-region or regional endpoint today: find out which location Claude Models on Google Cloud (Anthropic managed) uses. The migration's final step follows. Run a test request to confirm that the setup works, and then run your own code. Check the rate limits of the Anthropic managed offering before production traffic moves.